The Brightcove MCP server, which links Claude to a Brightcove video account, includes a set of analytics tools whose names start with `analytics_`. Its Claude marketplace listing names these five, among others:

```
analytics_get_summary
analytics_get_realtime_viewers
analytics_get_account_ccu
analytics_get_live_events
analytics_get_live_timeseries
```

The listing also shows SSAI tools with the same prefix, such as `analytics_get_ssai_impressions`, `analytics_get_ssai_ad_requests` and `analytics_get_ssai_session_summary`.